# Worked example: an admin who created Admin API keys leaves a Claude Enterprise organization

Priya created two Admin API keys in claude.ai: one for an invite script and one for a group sync job. She is leaving on Friday, and her team needs to know what happens to her access and to those keys.

**Her own access.** Signing Priya out everywhere (a beta Admin API operation) would end her sessions, trusted devices, and OAuth tokens for the organization, yet she could sign straight back in. The organization requires single sign-on, so disabling her identity provider account keeps her out. Because that alone might not close open sessions, the team signs her out of the identity provider first, signs her out of Claude second, and disables the account last.

**Her keys.** Both keep working. Admin API keys are owned by the organization rather than by the person who made them, and keys created in claude.ai have no expiry. Removing Priya, deprovisioning her through the identity provider, or lowering her role would leave each key active with the scopes that it started with. Any copy of a secret that she holds remains usable.

**The rotation.**

1. The team creates two replacement keys.
2. It switches the invite script and the sync job to the new keys.
3. It deletes the old keys.

Deletion can be done in either of two places: the **Keys** section of the API settings page at https://claude.ai/admin-settings/api-access (shown as **API** under **Organization settings** in claude.ai), or the API keys page at https://admin.claude.com/api-keys.